**curl example for Update RBAC Group Default Claude Code Managed Settings**

`POST /v1/organizations/claude_code/managed_settings/rbac_group_default` can be called with curl as shown below. The request stores default Claude Code managed settings that deny `Read(./.env)`, replacing any stored document. `$ANTHROPIC_API_KEY` holds an organization-level Admin API key with the `write:claude_code_managed_settings` scope. The API is in beta and serves Claude Enterprise organizations only.

```bash
curl https://api.anthropic.com/v1/organizations/claude_code/managed_settings/rbac_group_default \
    -H 'Content-Type: application/json' \
    -H 'anthropic-version: 2026-10-21' \
    -H 'anthropic-beta: ce-claude-code-managed-settings-2026-10-06' \
    -H "Authorization: Bearer $ANTHROPIC_API_KEY" \
    -d '{"settings": {"permissions": {"deny": ["Read(./.env)"]}}}'
```